Icons, artifact previews, and the Linux spellcheck dictionary in Claude Desktop on third-party (3P) each come from their own hosts. An artifact preview uses an iframe from `www.claudeusercontent.com` and assets from `cdn.jsdelivr.net`, `cdnjs.cloudflare.com`, and `fonts.googleapis.com`. Connector and site icons come from `www.google.com` and `*.gstatic.com`. On Linux, the dictionary download uses `redirector.gvt1.com`, which redirects to hosts under `*.gvt1.com`. A firewall team allows these non-essential service hosts as long as `disableNonessentialServices` is `false`.